**I run social and paid search for a small team, and someone told me the Windsor.ai plugin for Claude handles TikTok and YouTube as well as Google and Facebook. Is that right?**

That is correct. The Windsor.ai Ads and Marketing Data plugin, listed in the Claude marketplace, names both TikTok and YouTube among the platforms it analyzes. The nine sources that lead its listing are Instagram, Meta Ads (Facebook Ads), Google Ads, Google Analytics 4, YouTube, Search Console, TikTok, Google Business Profile and Facebook Pages. Data from these platforms reaches you through Windsor.ai, and the analysis can be done in Claude, Cowork and Claude Code.